**Four mistaken beliefs about administering a Claude Platform organization**

*"Members and keys need hand-written HTTP calls."* They do not. The Admin API is Claude Platform's API for organization management, and it handles members, invites and keys. A script can use it through an SDK or through the CLI.

*"So every report is in the SDKs too."* This generalization fails for the legacy Usage & Cost Reports. Their two endpoints, `usage_report` and `cost_report`, are absent from the Claude Platform SDKs and are curl-only. A developer who searches an SDK for a matching method will not find one, and should plan on curl for these two calls.

*"The legacy reports can be assumed on whichever platform we run on."* Availability is something to look up first. The page `https://platform.claude.com/docs/en/manage-claude/usage-cost-api.md` describes both legacy endpoints and says which platforms offer them, so read that list before a job comes to depend on either one.

*"A telemetry destination can only be added by API."* A telemetry destination is what you add when you set up OpenTelemetry API tracing on Claude Platform, and two routes lead to it. One is the Admin API and the other is the Console. An engineer who wants a repeatable script can take the first route, while someone doing a one-time setup can take the second. Selecting workspaces belongs to the API tracing setup as well, so decide which workspaces are in scope while planning the destination.